**Distributing a local MCP server without Node.js or Python**

Users who have neither Node.js nor Python on their machine can still install a local stdio Model Context Protocol (MCP) server if it is shipped with its runtime included. An installable package of that kind is an MCPB bundle. Within MCP Server Dev, a plugin in the Claude plugin marketplace, the skill that handles this packaging is `build-mcpb`.